Archiving an agent deployment and deleting one are recorded separately in the Claude API's list of compliance activities, so filtering on the type for one of them does not cover the other. A caller of `GET /v1/compliance/activities` who wants both events has to ask for two types. Deletion from the API platform is `platform_agent_deployment_deleted`, while archiving is `platform_agent_deployment_archived`. The `activity_types[]` filter takes an array, and it cannot be used together with `exclude_activity_types[]`:

```
GET /v1/compliance/activities?activity_types[]=platform_agent_deployment_archived&activity_types[]=platform_agent_deployment_deleted
```